**Running a managed local MCP server on selected operating systems**

To start a local MCP (Model Context Protocol) server on only some operating systems, an administrator leaves the entry's own `command` out and gives a `command` per system under `platformOverrides`. Claude Desktop accepted this form in `managedMcpServers` entries starting with v5.1231.0, released 2026-11-10, provided at least one system has a `command`. Devices on earlier versions discard such an entry, so the whole fleet should be updated beforehand. The alternative for mixed versions is an entry with its own `command`, but that server then runs on all systems.